A support operations manager is asked how much of a ticket queue automated systems can actually carry at a real company. One reported figure comes from Canto, the digital asset management company founded in 1990. In Anthropic's "Voice of the CEO" customer interview, CEO Wain Kellum said that Canto's agents, which run on Claude, handled half of the company's support tickets. He added that the agents "pick up some tickets on their own, generating and committing the code." The wording matters for the manager's estimate. Half is the share of support tickets that agents handled, while the independent pickup with generated and committed code applied to some tickets, with no share given. Kellum offered both points as evidence that Canto's move to agents was working, and both are his own account of Canto's results.